A freight broker's in-house tool was rewritten to speak only modern Model Context Protocol (MCP), revision `2026-07-28` and later, which sends version, identity and capabilities in each request's `_meta`. Pointed at three older carrier servers, it behaves differently each time: one returns an odd error, one never answers, and one appears to run the call.

All three servers are legacy, meaning they implement revision `2025-11-25` or earlier and expect a session opened with the `initialize` handshake. A modern-only client fails against a legacy server, and the failure has no fixed shape. The server may reject the request with an implementation-defined error, stay silent, or even process an era-ambiguous method under legacy semantics. A reply therefore does not prove that the pairing works. To reach these servers, the broker needs a dual-era client, one that supports both modern and legacy versions.